For quick experiments on an apartment-listing writer, an engineer likes to send raw cURL requests to the Claude API from a terminal. To save typing, she is about to put the access token into the shell profile that every session on the machine loads, including those that run the SDK service.

With Linked billing, in beta on the Claude API, a developer bills customers by calling as an operator service account, the developer's own service account for the OAuth app. cURL requests use that account's access token, read from `ANTHROPIC_AUTH_TOKEN`. The variable should be set only where the cURL requests run. SDK and CLI code relies on the account's federation settings, and `ANTHROPIC_AUTH_TOKEN` takes priority over federation. A dedicated terminal for cURL suits this, with `ANTHROPIC_AUTH_TOKEN` and `ANTHROPIC_API_KEY` unset where SDK and CLI code runs.